Forum users working with the Zoom REST API often ask what `account_id` and `grant_type=account_credentials` are, and how to move an integration over to Server-to-Server OAuth. The partner-built Zoom plugin for Claude lists both as common questions in its rest-api skill. The app type being left behind in that migration is one that the skill describes as deprecated for the REST API: the Marketplace JWT app type.